# Worked example: reading a Cowork tool decision

An admin on an Enterprise plan receives this `tool_decision` event from Cowork's OpenTelemetry export, which is available on Team and Enterprise plans. The identifiers are placeholders, and some attributes are omitted.

```json
{
  "tool_name": "Bash",
  "tool_use_id": "call-A",
  "decision": "accept",
  "source": "config",
  "classifier_verdict": "allow",
  "request_id": "request-B"
}
```

**The outcome.** Cowork logs `tool_decision` when a tool permission decision is made, and `decision` is either `"accept"` or `"reject"`. This call was accepted.

**The decider.** `source` is one of `"config"`, `"hook"`, `"user_permanent"`, `"user_temporary"`, `"user_abort"` or `"user_reject"`. Here `classifier_verdict` narrows `"config"` down. That attribute, sent by Claude Desktop 3.1623.0 and later, appears when the classifier of Auto mode (shown in Cowork as **Automatically approve**) decides the call, or when Cowork denies a call because the classifier gave no verdict. Every event that has it reports `source` as `"config"`. Some Auto mode calls have no `classifier_verdict` at all.

**The verdict.** `"allow"` means that the classifier approved. The alternatives are `"block"` (blocked, or a check that failed partway through), `"no_verdict"` (the check ran without a usable verdict) and `"unavailable"` (the check couldn't run or finish). Cowork denies the call in the last two cases.

**The execution.** `tool_use_id` uniquely identifies the call, so the admin searches for a `tool_result` event with `call-A` to see whether the tool succeeded.

**The origin.** `request_id` identifies the API request of the model response that contained the call. Claude Desktop 4.16336.0 and later send it. It is absent when that response has no request ID, or when no model response contained the call.